**Q: I look after our audience lists in Eulerian, and honestly I'm new to using Claude with outside tools. If we connect the two, what can Claude do with our segments?**

A: The connection is the Eulerian Marketing Platform MCP, an integration on the Claude marketplace that links Claude to your Eulerian Technologies account so that you can work in plain English. For audiences, its listing says that Claude can build, search and manage audience segments as well as external segments. Claude can also configure the audience engine, run saved queries and sync partner segments. Managing server-side user data workflows is part of the same Audiences area. In practice, that covers creating new segments as well as finding and maintaining existing ones.